Amazon Bedrock is a fully managed service for working with foundation models, often abbreviated as FMs. It gathers high-performing foundation models from leading AI companies, Anthropic among them, and makes that selection available through a single API. A developer who uses Amazon Bedrock therefore has a choice of models from several providers while connecting to just one interface. Anthropic's contribution to this lineup is its family of Claude models.